**Missing names when compiling against the Zoom Windows Meeting SDK**

A build that fails because `<cstdint>`, `AudioType` or `YUVRawDataI420` is missing has hit one of three problems with a documented fix, and a required include order is documented alongside them. Such errors are attributed to dependency bugs in the Zoom Windows Meeting SDK headers. The attribution comes from zoom-meeting-sdk-windows, a skill of the partner-built Zoom plugin in Anthropic's knowledge-work-plugins GitHub repository, and the fixes are collected in its Build Errors Guide.